While taking over a language school's vocabulary agent, a new maintainer finds the string `managed-agents-2026-04-01` in the request setup. The agent looks up words on a few dictionary sites only. She cannot tell what the dated string does and is tempted to delete it as leftover clutter.

The string is a beta header. On the Claude API, beta headers give access to experimental features and new model capabilities before they become part of the standard API. This one belongs to Managed Agents, the API her agent runs on.

The limit to dictionary sites comes from web domain restrictions, set as an `allowed_domains` list on the `web_search` and `web_fetch` entries of the agent toolset. That feature is in Beta in Managed Agents and the header is required, so she should keep it. In the Messages API, web domain restrictions have Available status and no required beta header is listed.